# Five mistaken beliefs about the Claude prefix check

The prefix check applies to Claude models with preserved thinking, such as `claude-mythos-5-2` and `claude-haiku-5-5`. A thinking block that fails it can produce a 400 error saying the block "is bound to a different conversation." Several beliefs about that error lead developers astray.

**"The block came from another user's session."** The check has no notion of sessions or users. It asks whether the content preceding the block differs from what was there before.

**"A retry, or deleting the named block, clears it."** An identical request carries an identical history, change included, so it cannot succeed. Taking out only the named block falls short too, even though the message suggests removal.

**"Adding a `thinking` parameter will change how my requests behave."** For requests that left `thinking` unset, sending `"type": "adaptive"` with `block_binding.prefix_mismatch_behavior` set to `"drop_block"` (beta header `anthropic-beta: thinking-binding-controls-2026-08-01`) changes nothing beyond the drop. Adaptive thinking is already the default on `claude-haiku-5-5` and every other model with preserved thinking.

**"`drop_block` is the right first step in every case."** Two cases call for removing the thinking by hand instead. One is an error that follows taking a secret, personal data, or injected text out of the history. The other is an integration whose requests turn thinking off.

**"Reverting my change restores everything."** Putting back what the code altered is an option when the change was recent, and it does revalidate the thinking that predates the change. Any thinking Claude produced since the change then fails instead. Remove those newer blocks or continue sending `"drop_block"`.